**We set `inferenceProvider` on every laptop, so I assumed third-party mode was forced. One colleague is still signed in with Claude.ai in Claude Desktop. How is that possible?**

Setting `inferenceProvider`, the managed-configuration key that picks the inference backend, does not by itself take away the login choice. With that key set, Claude Desktop opens in third-party mode unless the user chose to sign in to Claude.ai at the login screen. Your colleague most likely picked that option.

Two other keys remove the choice, and either one does it. You can set `deploymentMode` ("Deployment mode" in the app) to `3p`, or you can set `disableDeploymentModeChooser` ("Disable Claude.ai sign-in"). Both belong to the Capabilities category, and neither carries the Admin Console badge.